# Comparison: where running results and late results are treated differently

With async tools in the Claude Messages API, a *running result* reports that a call is still in progress, and a *late result* arrives afterwards for a call that already has a result. Several rules cover only one of the two.

**On a message thread**, the table shows where to expect a 404 error with the code `thread_not_found`:

| Situation | Running result | Late result |
| --- | --- | --- |
| A `tool_addition` block (mid-conversation tool changes, beta) defined the tool | Expected | Expected |
| It follows a response with an unfinished server tool call, MCP connector call, or run of Claude's code | Expected | Expected |
| The thread starts at a `compaction` block | Not listed | Expected |
| It follows a response that ended the turn, and the thread's `tools` has a server tool | Not listed | Expected |

**Position.** Both kinds go on a thread's continue request (any request after the opening create request) like other new messages. The late result has an extra rule: it goes in the first message, before any text. Another position can cause a 404 error or the `unexpected tool_use_id` error.

**Beside an unfinished server tool or MCP connector call**, `stop_reason` matters. After `tool_use`, one `user` message can give a new call a running result as its first result and also carry late results of earlier calls; don't hold a call to the wait tool there. After `pause_turn`, keep a late result until the next response that isn't paused. The API accepts it with the paused response, but Claude might take it for text in the other tool's output, tell the user, and wait.